After a project at her architecture practice wound down, IT administrator Hanne wants to remove a key setup that nobody uses and have her cleanup script log exactly what was removed. In the Claude API's beta External Keys endpoints, the operation is Delete External Key, which deletes an external key config:

```
DELETE /v1/organizations/external_keys/{external_key_id}
```

The response is an `ExternalKeyDeleteResponse` object. Its `type` is `"external_key_deleted"`, and its `external_key_id` is a string holding the ID of the deleted External Key. Hanne's script can take both from the parsed response:

```python
if response["type"] == "external_key_deleted":
    print("Deleted", response["external_key_id"])
```

The object also has an `id` field, but that one is deprecated, so `external_key_id` is the field for her log line.